A finance-tools startup wants an agent to produce a valuation spreadsheet that meets the analysts' checklist. Today the task, the checklist and "try up to five times" are all crammed into one long chat message.

Claude Managed Agents (beta, header `managed-agents-2026-04-01`) gives each of these its own field in the `user.define_outcome` event. The `description` states what to produce, the `rubric` holds the criteria, and `max_iterations` caps the iterations:

```json
{
  "type": "user.define_outcome",
  "description": "Build a DCF model for Costco in .xlsx",
  "rubric": { "type": "file", "file_id": "file_01..." },
  "max_iterations": 5
}
```

Here the checklist is a file referenced by its ID. The `rubric` is required, while `max_iterations` falls back to 3 when omitted. The event can also be sent at session creation in `initial_events`, which accepts only `user.message` and `user.define_outcome` and starts the agent loop in the same call.